**My coworker and I are on the same Claude plan, but she has the new combined version and I still see Chat and Cowork. Is our usage counted identically, and where do I look at mine?**

Open Settings > Usage to see your current usage. As for the comparison, it may not be identical. While the new Claude experience that merges Claude Cowork and chat rolls out, usage may be measured slightly differently for accounts that have it and accounts that don't.

Your situation is expected, because the rollout happens in stages and accounts on the same plan see the change at different times. On Pro, Max, or Ultra, a message box that still shows "Chat" and "Cowork" options means you don't have the new experience yet.